**Questions and Answers: Journal Entries and Reconciliation in the Finance Plugin for Claude**

*What does the `/journal-entry` command prepare?*
It prepares accruals, fixed asset entries, prepaids and payroll entries, with proper debits and credits.

*Is there more than one journal entry skill?*
Yes, the Finance plugin for Claude has two. The journal-entry skill produces entries with proper debits, credits and supporting detail. It is used for month-end accruals covering AP (accounts payable), payroll and prepaid items, for depreciation or amortization, and for revenue recognition. The journal-entry-prep skill produces entries with proper debits, credits and supporting documentation for month-end close. Its uses include accruals, prepaid amortization, fixed asset depreciation and payroll entries.

*What happens when I run `/reconciliation`?*
The command takes GL balances, meaning balances in the general ledger, and compares them with subledger, bank or third-party balances. It then identifies reconciling items.

*Which kinds of reconciliation does the reconciliation skill handle?*
Bank reconciliations, GL-to-subledger reconciliations and intercompany reconciliations are all among its stated uses. The skill works by setting GL balances against subledgers, bank statements or third-party data.

*Can the results go straight into a report?*
The plugin's marketplace listing says they should first be reviewed. Its wording is that all outputs "should be reviewed by qualified financial professionals before use in reporting or filings," which includes prepared entries and reconciliations.